**Q: We turned on the Compliance API this morning, but the Console Admin API key we made months ago still can't read the Activity Feed. Do we just wait?**

Waiting won't help, because the order of events matters. A Console Admin API key can read the Compliance API's Activity Feed only if the Compliance API was already enabled when the key was created. Your key predates that, so it can't read the feed. The fix is to replace it: now that the Compliance API is on, have someone with the admin role in your Claude Console organization create a new key at `platform.claude.com/keys/admin-keys`, and switch your feed reader to it. For future setups, enable the Compliance API first and create the key second.